**Q: A newer Claude Code CLI is out, but nothing in our Python source has changed. Do we have to make some code change in claude-agent-sdk-python to justify a release that includes it?**

No code change is needed. The release workflow of the Claude Agent SDK for Python tracks two versions separately: the package version and the version of the bundled Claude Code CLI. You can therefore publish a new package version whose only difference is an updated CLI. Trigger `.github/workflows/publish.yml` manually from the GitHub Actions tab, set the `version` input to the new package version (for example `0.1.5`), and set `claude_code_version` to the CLI you want bundled (for example `2.0.0` or `latest`).